**Worked Example: One Student, Two Claude for Legal Plugins**

Consider a law student who takes doctrinal courses and also works in a clinic. Anthropic's Claude for Legal repository serves these roles with separate plugins, `law-student` and `legal-clinic`, and the prefix of each command shows which role is in play.

For her courses, she prepares a reading and rehearses for class:

```bash
/law-student:case-brief
/law-student:cold-call-prep
/law-student:outline-builder
```

Case Briefer briefs the case in the format she prefers. Cold Call Prep predicts what the professor will ask and drills those questions beforehand. Outline Builder extends her outline, or starts one, from class notes and the casebook.

In the clinic, her first command is `/legal-clinic:ramp`. Student Ramp onboards her for the semester with clinic procedures, a tool walkthrough and practice exercises. If the clinic has configured formal review supervision, her professor uses `/legal-clinic:supervisor-review-queue`, the Supervisor Review Queue.

As exams approach, she returns to the study plugin:

```bash
/law-student:exam-forecast
/law-student:irac-practice
```

Exam Forecaster reads past exams from the same professor and forecasts likely emphases. IRAC Grader scores her practice essay, written in issue-rule-application-conclusion form, on structure, issue-spotting, rules and analysis.

When the term ends, she runs `/legal-clinic:semester-handoff`. Semester Handoff, the mirror of Student Ramp, writes case handoff memos, which are drafts for attorney review like every plugin output. Later she turns to Bar Prep Coach (`/law-student:bar-prep-questions`) for jurisdiction-aware essay and MBE (Multistate Bar Examination) practice targeted at her weak subjects.